**Who decides an agent's access under a grant**

An agent's access to an MCP server through workload authorization grants, a beta feature of self-hosted Claude Managed Agents, can be left to the rules of the authorization server. That happens when the `wag` vault credential names no scopes. Deployments that use the open-source server Keycloak should never leave them out. To name scopes, write them in one string separated by spaces, with values such as `tickets:read`, and send that string as the credential's `scope`.